**Title Vlasenko picked for a book about his startup?**

"Autonomous by Design". Kostiantyn Vlasenko, the creator of the stress management iOS app Respiro, gave that answer in the Claude Code Day Zero Questionnaire, a set of questions that Anthropic asks the founders in its "Day zero: founder stories" series. The question, in his profile dated May 1, 2026, was hypothetical: if someone wrote a book about his startup journey, what would it be titled? His reply consisted of the three-word title alone.